**Prompting Claude for troubleshooting and decisions**

Troubleshooting a complex problem, making a decision, and working through a critical thinking task are all cases where a prompt should give Claude instructions to follow one step at a time. The same holds whenever the writer wants Claude to look at a question from multiple angles. Claude Academy's Building with the Claude API course refers to these instructions as process steps and ties their use to complex problems.